**How to narrow what Claude can do in your browser**

The browser use tool on the Claude API (`browser_toolset_20260801`) bundles many member tools, and your application's executor code performs each call. Restrictions can live in two places: the request and the executor.

**Step 1: switch members off in `configs`.** Key the map by member name.

```json
{
  "type": "browser_toolset_20260801",
  "configs": {
    "javascript_exec": { "enabled": false }
  }
}
```

A misspelled key, a field besides `enabled` and `defer_loading`, or a map that disables every member causes `invalid_request_error` before Claude runs.

**Step 2: treat `defer_loading` as all or nothing.** It goes inside a member's `configs` value and is rejected on the entry itself. Setting it differently on two enabled members is rejected as well, so give every enabled member the same value.

**Step 3: refuse unavailable members in the executor.** When a call arrives for something disabled or not implemented, answer it and say why:

```json
{
  "type": "tool_result",
  "tool_use_id": "toolu_013h2Q55HcNwVyapSpy2s5ZG",
  "toolset_name": "browser",
  "is_error": true,
  "content": "Error: javascript_exec is not enabled in this environment."
}
```

**Step 4: filter URLs in the executor.** `configs` has no field for allowed schemes, so the check is your code's job. Reply to a blocked navigation with the same shape as in step 3, changing the string in `content` to `Error: Navigation refused. Only http and https URLs are allowed.` Both replies use a plain string, which error results allow.